`GetSession` is the AWS IAM action that authorizes reading a session's sub-resources on Claude Platform on AWS. It covers these routes:

```text
GET /v1/sessions/{id}/events
GET /v1/sessions/{id}/events/stream
GET /v1/sessions/{id}/resources
GET /v1/sessions/{id}/resources/{id}
GET /v1/sessions/{id}/threads
GET /v1/sessions/{id}/threads/{id}
GET /v1/sessions/{id}/threads/{id}/events
GET /v1/sessions/{id}/threads/{id}/stream
```

Sessions belong to Claude Managed Agents, and the action lives in the `aws-external-anthropic` IAM namespace. CloudTrail classifies calls to all eight routes as Data events.